A job board imports 800 postings overnight, each needing the same cleanup: normalize the title and pull out the salary range. The developer's plan is a script that feeds postings to helpers in small batches.

Claude Managed Agents (beta) has dynamic workflows for this. A workflow run handles many-piece work better than a roster of subagents: hundreds of documents, many sources to cross-check, or one step repeated across many items. Workflows are on by default on the `multiagent_20261001` type. Keep them on for every team, unless the user declines them or wants cost kept down, and say in `system` which tasks start a run. In Python, with `cleaner` created earlier:

```python
lead = client.beta.agents.create(
    name="Import lead",
    model="claude-opus-5-6",
    system="For a nightly import, start a workflow run that gives each posting to Posting cleaner.",
    multiagent={"type": "multiagent_20261001",
                "workflows": {"type": "enabled", "predefined_agents": [cleaner.id],
                              "inline_agents": {"type": "disabled"}}},
)
```

With workflows on, give the session a budget; its amount is in cents ("500" is $5).